An engineer at a solar-installation firm is writing one cleanup function for every Amazon S3 bucket the company ever connected to Anthropic for its quoting assistant. The draft treats any error as a bug.

The function needs a branch per status. With customer-owned storage for Enterprise Frontier Safeguards (EFS, a Claude Platform beta), the Admin API deletes an External Storage, Anthropic's record of a bucket, differently depending on the bucket's state:

- `pending_configuration` or `available`: the record is deleted at once.
- `active`: Anthropic refuses the delete.
- `draining`, the status after the last workspace detaches: the first call comes back as a 400 error with `external_storage_in_use`.

```python
client = anthropic.Anthropic()

deleted = client.beta.organization.external_storage.delete(
    "estrg_01SDCCSbTxrXDpWc1phhtcfK"
)
```

After that 400 error, the Python code gets the External Storage and reads `status.removal_started` to decide what comes next.